An automation consultant moved a client's desktop agent to the newest tool definition. His dispatcher looks for a field saying which action to perform, and that field is no longer in the calls.

He has adopted `computer_toolset_20260801`, the most recent shape of Anthropic's computer use tool, which declares one member tool per computer action. According to the Anthropic Computer Use Demo README (anthropics/claude-quickstarts), a model that supports this toolset calls each action as its own tool. `tool_use.name` is the member name, such as `left_click` or `screenshot`. The block carries:

```
toolset_name: "computer"
```

The input is that action's parameters, with no `action` discriminator. His dispatcher should recognize computer calls by `toolset_name`, choose the handler from `tool_use.name`, and pass the input along as that action's parameters.